**How high can I push the thinking budget on Claude Opus 4.5? I've seen two different upper limits quoted and can't tell which is current.**

Both are correct, under different conditions. For extended thinking on the Claude API, `budget_tokens` normally has to be less than `max_tokens`. A request with `max_tokens` at 8,000 needs a budget under 8,000, or it gets a 400 error.

The limit changes with interleaving, which is thinking between tool calls, turned on for Claude Opus 4.5 by the `interleaved-thinking-2025-05-14` beta. One budget then covers all the thinking blocks of an assistant turn, so it can be larger than `max_tokens`. The ceiling becomes the model's context window, and a value above that returns a 400 error.